**Measuring how many tokens were in context on a turn**

Tracking an agent's context growth on the Claude API requires the full token count per request, including tokens that passed through the prompt cache. A turn with 547 tokens written to cache and 148,481 read from it had 149,030 tokens in context, so the cached portions make up nearly all of the figure. Add the three usage fields `input_tokens`, `cache_read_input_tokens` and `cache_creation_input_tokens`, as in this Anthropic Python SDK function:

```python
def tokens_in_context(u):
    return (u.input_tokens or 0) + (u.cache_read_input_tokens or 0) + (u.cache_creation_input_tokens or 0)
```

Call it with the response's `usage`.